Minutes after an Owner at a marketing agency set a 7-day sign-in limit in the agency's Claude Enterprise organization, Joel on the help desk got messages from several copywriters who had been sent to the sign-in screen. Others in the same office carried on working. Joel wondered whether the change had half failed.

This is the expected result of enabling Shortened session length, the setting that caps session length for all users. Existing sessions older than the selected duration expire immediately, so copywriters whose sessions were more than seven days old were cut off at once. Other active sessions continue but expire no later than the selected duration. Anyone whose session expires is directed to sign in again, which is all the copywriters need to do.

Console Admins who enable the setting see the same behavior.